**WebFetch silence limit in Claude Code 2.1.336**

WebFetch, which Claude Code uses to fetch data from sites, gives up after 30 seconds with no data from a site as of version 2.1.336. Earlier it waited a minute or more. The environment variable `CLAUDE_CODE_WEBFETCH_SILENCE_MS` changes the limit, and a value of 0 turns the limit off:

```bash
CLAUDE_CODE_WEBFETCH_SILENCE_MS=0
```